`unset` is the shell command that clears environment variables blocking Workload Identity Federation (WIF) in the Anthropic SDK. Two situations call for it. A set `ANTHROPIC_API_KEY` or `ANTHROPIC_AUTH_TOKEN` wins precedence, so the SDK authenticates with it and never federates. A credential variable exported as an empty string can also win its precedence slot, and authentication then fails with an empty credential. Assigning `VAR=""` creates the second situation, so remove the variable entirely:

```bash
unset ANTHROPIC_API_KEY
unset ANTHROPIC_AUTH_TOKEN
```